**Troubleshooting: a newly added tool does not work in the Vertex AI course code**

These checks apply to the Python tool-use code from the Claude Academy course on Claude with Google Cloud's Vertex AI. With the basic infrastructure in place, a tool needs three things: its schema in the `tools` list in `run_conversation`, a case in `run_tool`, and an implemented function. Check them in that order.

**Claude never asks for the tool.** Look at the `chat` call in `run_conversation`. The `tools` list is what tells Claude about the available tools, so the schema has to be in it.

```python
response = chat(messages, tools=[
    get_current_datetime_schema,
    add_duration_to_datetime_schema,
    set_reminder_schema
])
```

**Claude asks for the tool, but the function never runs.** The `run_tools` function gathers the `"tool_use"` blocks (Claude's tool requests) from the message and passes each one to `run_tool`. That dispatcher compares the tool name with its branches, and a name with no branch reaches no function.

```python
def run_tool(tool_name, tool_input):
    if tool_name == "get_current_datetime":
        return get_current_datetime(**tool_input)
    elif tool_name == "add_duration_to_datetime":
        return add_duration_to_datetime(**tool_input)
    elif tool_name == "set_reminder":
        return set_reminder(**tool_input)
```

**The branch exists, but the call fails.** Confirm that the function named in the branch has been written. Because `**tool_input` unpacks the input as keyword arguments, the function must accept arguments with those names.

**`set_reminder` runs, but no reminder appears.** This is expected. The course's version is a placeholder that prints the timestamp and content and sets nothing on the system.